**A `Stop` agent hook that verifies tests in Claude Code**

This agent hook (`type: "agent"`, experimental) on the `Stop` event has a subagent verify that tests pass before Claude is allowed to stop:

```json
{
  "hooks": {
    "Stop": [
      {
        "hooks": [
          {
            "type": "agent",
            "prompt": "Verify that all unit tests pass. Run `npm test` and check the results. $ARGUMENTS",
            "timeout": 120
          }
        ]
      }
    ]
  }
}
```

The `$ARGUMENTS` placeholder inserts the hook's JSON input into the prompt, and `timeout` is in seconds. To let the hook run the tests, add an allow rule such as `Bash(npm test *)`. Agent hooks may change in future Claude Code releases, and command hooks are preferred for production workflows.